# Troubleshooting: Glob or Grep returned fewer results than expected (Python Agent SDK)

`Glob` matches file paths against a glob pattern, and `Grep` searches with a regular expression. An application built on the Python Agent SDK can find the reason for a short result in the tool's output dict.

**Glob stops at 100 paths.** Results are cut at a 100-file limit, and `truncated` is True when that happened. The optional `totalMatches` reports how many files matched before the cut. Read it together with `countIsComplete`: when that key is False, `totalMatches` is only a lower bound. These two keys need Claude Code v2.1.191 or later.

**Grep shows only part of the matches.** Check the paging inputs. `offset` skips the first N lines or entries, and `head_limit` then keeps the first N of what remains. The output has `appliedLimit` when `head_limit` truncated the result and `appliedOffset` when an offset was applied. The size before paging can appear as `totalFiles` in `files_with_matches` mode (Claude Code v2.1.208 or later) or `totalLines` in `content` mode (v2.1.210 or later).

**Grep ended early.** `timedOut` set to True means that the search stopped early and the results may be incomplete. It requires Claude Code v2.1.317 or later.

**A message interrupted the search.** Both tools set `stoppedByMessage` to True when a message sent to Claude stopped the search, on Claude Code v2.1.354 or later.

```python
def why_short(output: dict) -> list[str]:
    reasons = []
    if output.get("truncated"):
        reasons.append("Glob hit the 100-file limit")
    if output.get("appliedLimit") is not None:
        reasons.append("head_limit truncated the Grep result")
    if output.get("appliedOffset") is not None:
        reasons.append("an offset skipped earlier Grep results")
    if output.get("timedOut"):
        reasons.append("Grep stopped early")
    if output.get("stoppedByMessage"):
        reasons.append("a message to Claude stopped the search")
    return reasons
```